Anthropic's best practices for AI code migrations with Claude Code, published in July 2026, tell engineers not to focus on individual failures. Those are the job of the loop, meaning the multi-agent cycle of implement, review and fix. Fixer agents, which work through lists of errors and failed tests, burn the individual failures down. The engineer's attention belongs on the patterns.